**Will turning on OIDC login break scripts that use our existing server key?**

*We've been calling our self-hosted Claude Managed Agents server with the key it accepts out of the box. I figure single sign-on replaces that key, so I'd have to migrate every script first.*

It doesn't replace it. The default setup accepts one shared key, called the server API key, and that key continues to work after you enable single sign-on, as an administrator credential.

Single sign-on adds a second way in. Each person or service can call the server with a token issued by your OpenID Connect (OIDC) identity provider, and the server reads the groups in that token to decide which role the caller gets.